**Matching thread count to review rate in Claude Tag**

Claude Tag runs each task in its own Slack thread and runs as many threads as you start. Your ability to review them doesn't grow at the same pace, since every thread needing your judgment passes through you one after another. Keep the number of threads matched to how fast you review. Three conventions help: one channel per project, batched reviews, and marking closed threads.